**Q: If an admin changes the host's managed settings or launcher after I've resumed a session, Claude Desktop will flag that it's no longer pinned to Bedrock, won't it?**

No message appears. After a Claude Code session saved on a Linux or macOS SSH host is resumed with `/resume` (Claude Desktop 6.28899.6 or later), any managed settings that the host has or gets must keep holding it to Amazon Bedrock. A launcher, the program that starts Claude Code on the host, must keep passing on every option and variable. Otherwise, the conversation is no longer held to Amazon Bedrock. Claude Desktop checks the host's provider up to the first message, and again only if the host's address is edited.